**`ROLLUP_BREAKDOWN` and `COST_BASIS_INVENTORY` in tres-report-create**

`ROLLUP_BREAKDOWN` and `COST_BASIS_INVENTORY` are two TRES Finance report formats that need extra parameters under the rules of the `tres-report-create` skill (TRES Finance plugin for Claude Code). The first must receive `identifier_In`, the rollup parent hashes to decompose. The second must receive exactly one `children_Asset_AssetClass_In`, an asset-class id, and it triggers through the `transaction` query as an exception to the usual mapping from a report's `entitiesType` to its query. Without these params the report comes back empty or errors.